Users see nothing in the task pane when the Claude for M365 add-in (Excel, PowerPoint, Word, or Outlook) refuses an OpenTelemetry collector address, such as an `otlp_endpoint` that is not a valid URL or that contains a password. An administrator who suspects a refusal should open the task pane's browser console. A single warning is logged there, and it begins with:

```text
[claude] Telemetry collector not used
```